**Q: A teammate told me I can validate a subagent's structured output in a `SubagentStop` hook by reading `last_assistant_message`, and block it there if it's wrong. Is that the right approach in the TypeScript Agent SDK?**

Your teammate is describing behavior that was reverted one release after it arrived. Version 0.3.353 of the Claude Agent SDK for TypeScript let `SubagentStop` hooks block structured output or read it in `last_assistant_message`. Version 0.3.354 reverted that ability, so a hook written against 0.3.353 stops doing this job after an upgrade.

The replacement is a `PreToolUse` hook on `StructuredOutput`. Move your check out of the `SubagentStop` hook and register it as a `PreToolUse` hook for `StructuredOutput` instead.